**New sessions are refused, so should I shut down the old ones?**

*Creating sessions with `async_tools` just began failing for us with "is not available for this session". I figure the sessions we already have are next, so I was going to tear them down and rebuild without the feature.*

Leave them in place. In Claude Managed Agents (beta), when Anthropic stops offering async tools for new sessions, the sessions that already exist keep them.

The 400 you're seeing (code `async_tools_unsupported`) applies to creation. Withdrawal is only one of its possible causes: Anthropic may also not offer async tools to the caller or for that session's configuration. For new sessions, omit `async_tools` or contact support.